The context editing beta on the Claude API (header `context-management-2025-06-27`) clears selected content, such as old tool results or earlier thinking blocks, from a conversation as it grows. All of that clearing happens on the server, before Claude receives the prompt. The history that your application stores and sends stays complete and unmodified. Because the edited version is produced by the API, the client holds no second, shortened transcript and has nothing to reconcile against its own records.